Consider a Claude Managed Agents (beta) session started by a scheduled job overnight, with no person at the terminal. Under the `auto` permission policy, a tool call can still pause and wait for approval. The safe response in that situation is to refuse it, and approving all paused calls is ruled out in every case. In a Rust event loop, the developer-written `approve` function holds this choice, and for an unwatched run it returns `false`:

```rust
// Nobody is watching this run, so paused calls are denied.
fn approve(_name: &str, _input: &serde_json::Value) -> bool {
    false
}
```